Gardeners using a vegetable-plot planner want to return weeks later and reread what the agent suggested for spring planting. The developer wonders whether the conversation survives once the app disconnects, and how the platform classifies that stored data.

In Claude Managed Agents (beta, header `managed-agents-2026-04-01`), a session is a stateful resource. Its transcript persists until the developer deletes it, so the spring suggestions remain after the stream closes. In the Python SDK, `client.beta.sessions.events.list(session.id)` returns the session's event history. Old sessions stay as well, and removing them is the app's job.

On classification, the session event stream is not eligible for Zero Data Retention (ZDR). One exception exists: self-hosted Managed Agents under Legacy ZDR. Unless the planner runs in that specific setup, its sessions fall outside ZDR.